Rovo MCP Server is Atlassian's server, and it is what the Atlassian connector for Claude consists of. Its listing in the Claude marketplace says that it "enables secure, permission-aware access to Jira, Confluence, Loom, Bitbucket and more." The same listing names three kinds of work that the Rovo MCP Server supports: summarization, creation and multi-step actions.